Preparing a newsletter item on AI in office software, a technology reporter needs a number that shows how much work an AI spreadsheet product actually handled in a single month. User counts alone don't tell him that.

Anthropic's case study of Fundamental Research Labs gives a volume figure for Shortcut, the lab's Claude-powered spreadsheet tool for Excel, Google Sheets, and a standalone web and desktop app. Almost half a trillion tokens were processed through the Shortcut platform in January 2026. Tokens are the units of text that a language model processes. The reporter should keep both qualifiers when he prints the number: the total was almost half a trillion, and it describes the month of January 2026 specifically.